A finance lead asks her team whether moving a heavy lookup out of their main Claude API agent would actually lower the bill. She wants numbers before approving the rework.

The relevant pattern is a subagent, a nested messages loop with its own context that returns one line to the main loop, called the orchestrator. The Claude Cookbook's cost optimization example, published August 9, 2026, measured it on a three-claim insurance queue. The precedents lookup ran once in a Haiku subagent, which peaked at 117,248 input tokens. The orchestrator received only the one-line extract, used `cache_control={"type": "ephemeral"}`, and topped out at 17,946 tokens of context.

Subagent and orchestrator together cost $0.3978, which was 78% cheaper than the unmanaged loop. Those figures came from one example workload. The pattern wins when the subtask's tool results are large relative to the parent's cached prompt.